A free-win diff is a code change in Claude API cost optimization that does not lower output quality, and adding per-request `response.usage` logging is one of them. When an application has no such logging yet, the cost analysis notes the addition as a change to make and carries on with an estimate drawn from the request-building code. The work does not wait for logs to exist.